# Getting a second look at code before merging

Hana is the only developer at a three-person startup, so nobody reads her changes before they ship. Her workaround is rereading her own diff the next morning.

Claude Code's bundled `/code-review` skill, also reachable as `/review`, checks code for correctness bugs. With no target it reviews the current diff. She can instead pass a PR number, a branch, or a path. It also accepts one of `low`, `medium`, `high`, `xhigh`, `max`, or `ultra`.

For today's uncommitted work she runs:

```
/code-review
```

To review pull request 1234 at the `high` level:

```
/code-review high 1234
```

The `ultra` option works differently from the others: it runs a deep, multi-agent review in the cloud. Hana chooses it before a large billing rewrite goes out:

```
/code-review ultra
```